**The well-structured prompt example**

The "well-structured prompt example" in the appendix of Anthropic's guide "Scaling agentic coding across your organization" asks Claude Code to build a complete REST API for user management. After the task line, it lays out project requirements under labeled headings, among them tech stack, functional requirements, expected API endpoints and data model requirements.

```
claude-code --task "Build a complete REST API for user management with authentication, validation, and comprehensive testing"
```